The clean-data-xls skill, found in the financial-analysis plugin of Anthropic's anthropics/financial-services repository, lists encoding and errors among the issues Claude should detect in a spreadsheet. Encoding issues are mojibake, meaning garbled characters such as `Ã©` or `â€™`, and non-printing characters. The error values it looks for are `#REF!`, `#N/A`, `#VALUE!` and `#DIV/0!`.